A presentation coaching agent built on the Claude API reviews a deck slide by slide, adding one rendered image per turn. Its logs show the request body swelling with each step and responses taking longer near the end of a long deck.

Base64 images are a likely cause. In multi-turn conversations and agentic workflows, every request resends the full conversation history, so the complete bytes of each earlier base64 slide travel again on every turn. Request size and latency can rise significantly as a result.

The remedy is to upload each slide to the Files API and place only its reference, `{"type": "file", "file_id": ...}`, in the image block's `source`. Payloads then stay small however many slides pile up in the history. This fix is not open to agents on Amazon Bedrock or Claude Models on Google Cloud (Google managed), which are restricted to base64 sources.